The local session messages endpoint of the Claude Compliance API, available to Claude Enterprise organizations, returns the transcript of a session that ran on a user's machine. It reconstructs the transcript from captured Claude API calls. The result includes user prompts, assistant text, tool calls and the text portions of tool results, each returned as it was sent apart from size truncation. Nothing masks URLs, credentials or personal data in that content, so treat transcripts as sensitive.